# How to Budget a Hackathon Week, According to Three Winners

These steps combine advice from prize winners at Anthropic's Built with Opus 4.7 Claude Code hackathon. Each recommendation comes from one builder's experience.

**1. Write the specs before the code.** Paula Vásquez-Henríquez took third place with Maieutic, a coding environment designed to slow students down at key moments. She gave two days to pure thought work, producing a design spec and a technical spec before writing a line of code. "Maieutic exists because students jump straight to code, and the only way I built it well was by refusing to do exactly that myself," she said. She acknowledged that the two days felt slow under pressure to ship, and credited them with letting the rest of the week move fast.

**2. Make the eval the first commit.** An eval scores a system's answers against ground truth, meaning answers known to be correct. Benjamin Torralbo, whose home repair app MaestrIA won the "Keep Thinking" Prize, built an auditable one with 9 dimensions, run against 12 real cases for which his carpenter father recorded the ground truth. He ranked it as the most important thing he did and said he would start with it if he entered again. His phrase for this was "Eval first, features later."

**3. Hold the last day for the demo video.** Rene Hangstrup Møller, winner of Most Creative Use of Opus 4.7 for Virtual Puppet Theater, went up against the deadline while making his 3-minute video with Claude and Hyperframes. "Many people in the hackathon Discord warned about this, and they were right," he said. "Next time, I'd reserve that entire last day just for producing the demo."